**`tools` and `tool_choice` play different roles under preserved thinking**

`tools`, the array of tool definitions in a Claude API request, sits ahead of all the thinking in a conversation. On models with preserved thinking, such as Claude Opus 5.6, adding, removing, or changing a tool there invalidates that thinking, and one reworded sentence in a description is enough. A deferred tool is the exception. `tool_choice` is the setting for switching tool use off in one request: send it with the value below and repeat `tools` exactly as before.

```json
{"type": "none"}
```